# Frequently asked questions: starting with Claude Managed Agents in TypeScript

**Which package provides Managed Agents?**
The Anthropic SDK does. Run `npm install @anthropic-ai/sdk` and bring it in with `import Anthropic from "@anthropic-ai/sdk"`. The Managed Agents methods are grouped under `client.beta`, among them `client.beta.agents.create`, `client.beta.environments.create` and `client.beta.sessions.create`.

**Do I have to pass an API key to the constructor?**
No. Called with no arguments, `new Anthropic()` picks up credentials from its surroundings: the `ANTHROPIC_API_KEY` variable, the `ANTHROPIC_AUTH_TOKEN` variable, or a profile made by `ant auth login`. For local development this is better than writing a key into the code. Reserve `new Anthropic({ apiKey: "your-api-key" })` for cases where one specific key has to be injected.

**What does creating a cloud environment look like?**
An environment takes a name and a `config` that sets its type and networking:

```typescript
import Anthropic from "@anthropic-ai/sdk";

const client = new Anthropic();

const environment = await client.beta.environments.create({
  name: "my-dev-env",
  config: {
    type: "cloud",
    networking: { type: "limited", allow_package_managers: true, allow_mcp_servers: true },
  },
});
console.log(environment.id); // env_...
```

**What is the environment ID for?**
The value of `environment.id` begins with `env_`. It goes into the `environment_id` field when a session is created.

**Where can I see the trace of a session?**
Build the address from the session's ID: `https://platform.claude.com/workspaces/default/agents/sessions/${session.id}`.

**Does that address work for every API key?**
The `default` segment is correct only when the API key is in the Default workspace. With a key from any other workspace, put that workspace's ID in its place. This is worth checking when the client resolves its credentials from the environment, since the code itself does not show which key is in use.